`INC-2017.md` is a test fixture in Anthropic's `anthropics/oncall-kit` GitHub repository, stored under `test-fixtures/corpus/threads/`. Its heading marks it as invented:

```
# INC-2017 — 2026-06-04 (FICTIONAL — test fixture)
```

The file is a chat log of a made-up incident. An `alerts-bot` message reports `mq-depth` firing at 13:31, and a responder named Mel Ortiz takes it. Mel first suspects slow upstream CI, rules that out, and checks the `mq.depth` panel, coordinator logs and the releases feed. The root cause is a mass-retry storm after an infrastructure blip. Mel pauses retries, the backlog drains, and the thread resolves at +38m.